Claude 3D Builds counts toward the usage limits of the person's plan. A design uses more than a typical chat does. 3D Builds is the artifact type in which Claude creates 3D models of physical objects from a description, and it is available in beta on the Pro, Max, and Ultra plans.